A property-inspection agent receives full-size photos and long permit records as tool results. When it finishes a room, the client code collapses those results into one-line notes. The team is moving to a Claude model that runs the preserved-thinking check, which compares the conversation as sent.

This technique, client-side pruning, rewrites earlier turns. On models that run the check, the rewrite invalidates every later thinking block, and Anthropic lists it as having no workaround.

On those models the work moves to two other points. Before the first Claude API request that carries a tool result or image, size it to what the task needs, for example by downscaling photos and trimming records. Later in the session, clear through server-side context editing or server-side compaction, since neither counts as an edit. Anthropic's Preserved thinking page says which models run the check.